**Are there timing numbers for a session thread on Bedrock?**

*I'd like to chart how long my Managed Agents threads take on Bedrock. Does the thread object report any times in seconds?*

Timing figures live in the `stats` object. The example response of Get Session Thread (Amazon Bedrock), `GET /anthropic/v1/sessions/{session_id}/threads/{thread_id}` in the Claude API's beta Managed Agents interface, lists three values for the thread:

```json
"stats": {
  "active_seconds": 0,
  "duration_seconds": 0,
  "startup_seconds": 0
}
```

Those fields are `active_seconds`, `duration_seconds` and `startup_seconds`, all `0` in the sample. A field named `active_seconds` also appears in the separate `usage` object, so name the full path, such as `stats.active_seconds`, when you read it.